**Pull request description: sort Claude batch results into follow-up queues**

*What changes.* Our TypeScript worker generates product blurbs through the Message Batches API, which processes Claude Messages API requests asynchronously. This PR adds the step that reads a finished batch and decides what happens next for each product.

```typescript
const fixFirst: string[] = [];
const resend: string[] = [];

for await (const result of await client.messages.batches.results(
  messageBatch.id,
)) {
  switch (result.result.type) {
    case "succeeded":
      for (const block of result.result.message.content) {
        if (block.type === "text") console.log(result.custom_id, block.text);
      }
      break;
    case "errored":
      if (result.result.error.error.type === "invalid_request_error") {
        fixFirst.push(result.custom_id);
      } else {
        resend.push(result.custom_id);
      }
      break;
    case "canceled":
      console.log(`${result.custom_id} was canceled`);
      break;
    case "expired":
      resend.push(result.custom_id);
      break;
  }
}
```

*Notes for reviewers.*

- Both `await` keywords in the loop header are intentional. The call to `results` is awaited, and the async iterable it yields is then walked with `for await`, delivering one result per pass.
- At submission, each entry of `requests` was given the product's SKU as its `custom_id`, next to the `params` holding `model`, `max_tokens` and `messages`. That string returns as `result.custom_id`, so the queues hold SKUs.
- A `"succeeded"` result has its reply under `result.result.message`; only `content` blocks of type `"text"` are printed.
- The repeated `error.error` is correct, because the error type sits two levels down. `"invalid_request_error"` signals failed validation, so those SKUs wait in `fixFirst` until the request is corrected. Every other error type is treated as a server error and is safe to send again unchanged.
- An `"expired"` request should be resubmitted, so it joins `resend`. A `"canceled"` one is only logged.